A research coordinator needs finished Phase 3 studies in her disease area, followed by the full details of the closest match. The clinical-trial-protocol skill from Anthropic's anthropics/healthcare GitHub repository does this in Step 3 through the ClinicalTrials.gov MCP Server, a required tool for its research step.

The server provides two tools. `search_clinical_trials` takes condition, intervention, sponsor, location, status, phase and max_results. Status is one of "recruiting", "active", "completed" or "all"; phase is "1", "2", "3" or "4"; max_results defaults to 25 and is capped at 100. For her request, status would be "completed" and phase "3".

`get_trial_details` takes an nct_id, a trial's identifier such as "NCT04267848", and returns eligibility, outcomes, design and contacts for that trial.